**We keep hitting the same handful of problems with our Zoom App: sometimes a blank panel, sometimes an API that won't work, sometimes login going in circles. Is there a cheat sheet from symptom to likely cause?**

The Zoom Apps SDK 5-Minute Preflight Runbook, from the partner-built Zoom plugin in anthropics/knowledge-work-plugins, has a fast decision tree for those three symptoms.

- A blank panel points to the domain allowlist, HTTPS or CSP headers.
- An unavailable API points to the wrong running context (for example `inMeeting` versus `inMainClient`) or to a capability that was not granted.
- An OAuth loop or failure points to a mismatch in the redirect, the state or the scope.